`encrypted_code_execution_result`, an object in the Claude Messages API, holds the output and exit code of Python code that Claude ran with the code execution tool. Its standard output is in encrypted form, and the object is sent back in a later request. The field `encrypted_stdout` takes the place of `stdout`. The remaining fields are `stderr`, `return_code` and a `content` array of `code_execution_output` items, each with a `file_id`.

```json
{
  "type": "encrypted_code_execution_result",
  "encrypted_stdout": "ENCRYPTED_STDOUT",
  "stderr": "",
  "return_code": 0,
  "content": [{"type": "code_execution_output", "file_id": "FILE_ID"}]
}
```